**Q: I'm about to paste the certificate renewal commands for a Claude Enterprise MCP tunnel into a terminal. What do they take for granted about my setup?**

When you renew your own server certificate, these defaults apply unless a step says otherwise:

* **Helm:** the commands use `values.yaml` and the name `mcp-tunnel`.
* **Docker Compose:** the commands run in the install's deployment directory.

Check your install's name before pasting. An install with another install name uses that name in place of `mcp-tunnel` in each of its steps and commands, so something like `kubectl -n mcp-tunnel` has to be edited. The substitution also carries over to steps and commands on the documentation pages that the renewal procedure links to.